RAG and tool use solve different data problems in a Claude support chatbot. Retrieval Augmented Generation (RAG) fetches the information relevant to a query, and it fits large amounts of static and dynamic context that would raise costs and slow responses if placed in every prompt. Tool use, through which Claude retrieves information dynamically from external tools or APIs, fits queries about real-time information such as account balances or policy details. Embedding-based RAG is not sufficient for those real-time queries.